**Q: Our GitHub pull requests get comments from the Code Review service. If `/eval-builder` gives us a great recall score, can we expect identical results there?**

Not necessarily. The scores from Claude Code's `/eval-builder` (public beta) measure the `/code-review` command. That holds for both Recall, the number of known bugs caught, and Noise, the average number of comments on healthy pull requests. The Code Review service that comments on your pull requests on GitHub runs its own review, so its results can differ from what the eval shows.

The two do share a file. The managed Code Review service reads the same `REVIEW.md`, so merging a tuned rule into your default branch can change its reviews too.